Finding out which version number a prompt change produced requires no extra lookup in Claude Managed Agents: the number is on the object that the change returns. In the Ruby SDK, the beta method that makes the change is `client.beta.agents.update`. Supply `agent.id`, then `version: agent.version`, then the new instructions under `system_:`. Two version values are therefore in play, the one sent with the request and the new one read from the result.

```ruby
new_prompt = "You are a helpful coding agent. Always write tests."

updated_agent = client.beta.agents.update(agent.id, version: agent.version, system_: new_prompt)
puts "Sent #{agent.version}, now #{updated_agent.version}"
```